**A teammate approved my pull request, but I'm not sure Claude Approvals will count it. What makes an approval valid?**

Three things decide whether Claude Approvals can count it. The account giving the approval needs write access. The approval has to arrive in a GitHub review or in an `@claude approve` comment; either form works. And it has to be on the latest commit, or on an earlier commit that still counts.

That last point matters if you pushed after your teammate approved. When the diff's text matches the approved version, an earlier approval that GitHub hasn't dismissed can count. When the text differs, earlier approvals can stop counting, and the `reuse` key in `.claude/approvals.yml` is how a policy keeps some of them.